**How an explicit theme toggle wins on Claude for Manufacturing pages**

An explicit theme choice on a Claude for Manufacturing page has to win whether it selects light or dark. Three layers of CSS tokens achieve this. Light values live on a plain `:root`; the `prefers-color-scheme` query carries the guard `:not([data-theme="light"])`, so a light toggle switches it off; and `:root[data-theme="dark"]` repeats the values, so a dark toggle takes effect on its own. This structure is the "Both themes, always" rule in the plugin's `shared/artifact-style.md`, which treats skipping dark mode as a mistake.